When a skill needs to be present in a cloud session started from Claude Desktop's Code tab, placing it in `~/.claude/skills/` won't achieve that, since cloud sessions don't load that personal directory. In its place they load whichever skills are enabled for your claude.ai account. Local sessions pick up those claude.ai account skills as well, unless your organization has set `disableSideloadFlags`, in which case local sessions go without them.